Friday afternoon, and a solo counsel at a restaurant group wants to write up a harassment complaint before the weekend. He has interviewed the person who complained, but the accused manager's interview is set for Monday.

He should expect a warning rather than a draft. Before a first memo, the internal-investigation skill in the employment-legal plugin of Anthropic's claude-for-legal repository tells Claude to read the full investigation log. Claude is told not to draft, and to warn the attorney, until three things are complete:

1. At least one log entry exists for each open issue.
2. Entries are present for both the complainant (who raised the allegation) and the respondent (who is accused).
3. The sources checklist has been reviewed, with any high-priority open items flagged.

His log fails the second condition, so the manager's account needs to be logged first.